**Reference card: the same caching edit in Python and TypeScript**

Both the Python and TypeScript SDKs from Anthropic let code reach a turn's tool results inside the beta tool runner's loop, before Claude receives them. (The tool runner is the helper that executes tools and manages the request cycle.) This card lines up the syntax for adding `cache_control`, the field that enables prompt caching on a tool result.

| Step | Python | TypeScript |
|---|---|---|
| Iterate | `for message in runner:` | `for await (const message of runner)` |
| Condition to fetch | `message.stop_reason == "tool_use"` | `message.stop_reason === "tool_use"` |
| Fetch | `tool_response = runner.generate_tool_call_response()` | `await runner.generateToolResponse()`, stored in `toolResultMessage` |
| Value on other turns | `None` | `null` |
| Guard | `tool_response is not None` | `toolResultMessage && typeof toolResultMessage.content !== "string"` |
| Blocks to loop over | `tool_response["content"]` | `toolResultMessage.content` |
| Select | `block["type"] == "tool_result"` | `block.type === "tool_result"` |
| Set | `block["cache_control"] = {"type": "ephemeral"}` | `block.cache_control = { type: "ephemeral" }` |
| Commit | `runner.append_messages(message, tool_response)` | nothing further |

Three rows deserve attention when moving between the languages.

The method names differ by more than casing. Python's contains the word "call" and TypeScript's does not, and the TypeScript one is awaited.

Python hands back a plain dict, `{"role": "user", "content": [...]}`, so its fields and blocks are read with string keys. The TypeScript guard carries an extra test that excludes string content before iterating.

The last row is the behavioral difference. In Python, both the assistant message and the edited response go to `append_messages()`, and that call keeps the runner from appending the original. In TypeScript, the in-place change is the whole job, as the runner appends the modified result for you.